Code that assembles file destinations from folder and file names should make sure that each result starts with `/`. In Claude Managed Agents (beta), a destination such as `inputs/rules.yaml` should be written as `/inputs/rules.yaml`, because these paths should be absolute. The `inputs` folder does not have to exist beforehand: missing parent directories are made automatically, under `/mnt/session/uploads/` in the session's sandbox. The assembled string goes in `mount_path`, the field of a file entry in the session's `resources` array.